The Slack bridge for Claude Managed Agents in anthropics/claude-quickstarts expects a `claude-lock.json` next to `package.json` containing both an agent ID and an environment ID. The file is missing if `ant apply agents environments` was never run there or was run from a different directory, and it is incomplete if the command stopped partway. Rerunning the command from the bridge directory, and reading whatever error it reports, is the remedy. The message that signals this state is `FATAL: no agent or environment ID`.